`tool_info.verified_origin` reports whether Anthropic has confirmed a tool server's address in an Inference hooks tool call frame (Claude Enterprise only), the request listing Claude's tool calls for an AI security server. Every tool with an `origin` has it. It is `true` only when Anthropic connects to the server itself; `false` says no more than that the origin is unconfirmed. Since another tool can share a name or `tool_info.type`, neither should earn an allow alone.

```python
def is_confirmed(info, expected_origin):
    return info.get("origin") == expected_origin and info.get("verified_origin") is True
```